**Terraform for Claude Platform: possible? And does one credential cover every resource?**

Terraform can manage Claude Platform resources, and it also supports importing resources that already exist. As for your second question, don't assume one credential is enough: the credentials needed depend on the kind of resource, so check the requirement for each kind you plan to manage.

Anthropic's Terraform documentation on platform.claude.com covers, or links to pages that cover, installation, authentication, per-resource credentials, how each resource behaves under Terraform, and importing. For keeping agents, environments, skills, memory stores, vaults and deployments as version-controlled files, note that the recommended way is `ant apply`, a command of Anthropic's `ant` CLI.